**Q: Scopes for add / get / update / remove of a Zoom Room in Zoom Phone?**

The granular scopes reference in the Zoom plugin, a partner-built Claude plugin in Anthropic's knowledge-work-plugins repository, gives one OAuth scope name per operation. Adding a Zoom Room to Zoom Phone uses `phone:write:room`. Getting a Zoom Room under a Zoom Phone license uses `phone:read:room`, and updating it uses `phone:update:room`. Removing the room from a Zoom Phone account uses `phone:delete:room`. Each is listed only with an `:admin` or `:master` suffix, so the strings to request look like this:

```
phone:write:room:admin    phone:write:room:master
phone:read:room:admin     phone:read:room:master
phone:update:room:admin   phone:update:room:master
phone:delete:room:admin   phone:delete:room:master
```

The unsuffixed names do not appear for these four endpoints.